**Gateways (Red Team Access and Specialized Access)**

The Gateways requirement in Anthropic's Cyber Verification Program applies when a customer with Red Team Access or Specialized Access operates a gateway or proxy in front of the model. It sets three conditions. The gateway must admit only Approved Users (the people approved under the grant) or their workload identities. It must use a short-lived credential of its own. Its logs and transcripts must stay restricted to Approved Users and the customer's security, IT-administration, or trust-and-safety teams.